**Code review: a workspace teardown routine in the Anthropic Rust SDK**

The change under review retires a workspace and a service account through the beta organization namespace of the Anthropic Rust SDK. The author first planned to call `delete` on both. The revised version follows, with each variable holding the params struct named beside it.

```rust
// rule_params: WorkspaceRemoveParams
client.beta().organization().federation().rules().workspaces().remove(rule_params).await;
// member_params: WorkspaceRemoveParams
client.beta().organization().service_accounts().workspaces().remove(member_params).await;
// account_params: ServiceAccountArchiveParams
client.beta().organization().service_accounts().archive(account_params).await;
// workspace_params: WorkspaceArchiveParams
client.beta().organization().workspaces().archive(workspace_params).await;
```

**Comment 1.** Switching to `archive` was necessary, because neither `service_accounts()` nor `workspaces()` has a `delete` method. The third call sends `POST /v1/organizations/service_accounts/{service_account_id}/archive` and returns `BetaServiceAccount`. The fourth sends `POST /v1/organizations/workspaces/{workspace_id}/archive` and returns `BetaWorkspace`.

**Comment 2.** The two `remove` calls look alike but reach different endpoints. The first is `DELETE /v1/organizations/federation_rules/{federation_rule_id}/workspaces/{workspace_id}`, which takes a workspace off a federation rule. The second is `DELETE /v1/organizations/service_accounts/{service_account_id}/workspaces/{workspace_id}`, which removes a service account's workspace membership. Each returns `WorkspaceRemoveResponse`.

**Comment 3.** Consider logging the current links before removing them. Both nested resources offer `list(WorkspaceListParams)`. For a federation rule it is a GET on `/v1/organizations/federation_rules/{federation_rule_id}/workspaces` returning `Page<BetaFederationRuleWorkspace>`. For a service account it is a GET on `/v1/organizations/service_accounts/{service_account_id}/workspaces` returning `Page<BetaServiceAccountWorkspaceMember>`.

**Comment 4.** The matching setup routine should use `add(WorkspaceAddParams)`, a POST to those same two collection paths. It returns `BetaFederationRuleWorkspace` on the federation rule resource and `BetaServiceAccountWorkspaceMember` on the service account resource.

**Comment 5.** The awaited values are discarded here and should be handled before merging.